The Plugin Management plugin, according to its Claude marketplace listing, lets users do three kinds of tailoring. They can configure MCP servers, adjust how a plugin behaves, and adapt templates so that they match how their team works. These tasks belong to the plugin's wider purpose of fitting plugins to an organization's tools and workflows.